**Why would I break a conversation on purpose? I just want to count how often my Claude agent loses its thinking.**

A count of preserved-thinking breaks is trustworthy only once you've watched the API report a break you caused. If the check isn't running for your requests, a clean result tells you nothing.

The `--self-test` mode of `drop_block_probe.py` supplies that control. It runs a one-turn conversation against your target model (Claude Sonnet 5.5, say) to mint a thinking block, whose `signature` records the conversation before it. It then replays the block twice: once honestly as turn two, and once with the first user message changed. The honest replay should drop nothing, and the edited replay should report a dropped block. Record both responses in your report.